**`limit` on List Service Accounts**

The optional `limit` query parameter sets how many results the Claude API's List Service Accounts endpoint (`GET /v1/organizations/service_accounts`) returns per page. Its default is 20, its minimum is 1 and its maximum is 100. Further results are fetched with the `next_page` cursor from the response. The endpoint needs an OAuth access token with the `org:admin` scope; Admin API keys are not accepted.

```
GET /v1/organizations/service_accounts?limit=50
```